**I see two OAuth apps in our Claude Console: one labeled for Linked billing, one that powers the Claude login on our website. Which gets the connector, or do I make a third?**

Use the one that already powers signing in with Claude on your website. That holds even though a separate app exists for Linked billing, and a third app is the wrong move.

The reason is the `sub` identifier. Every OAuth app in the Claude Console gives a person a different `sub`. If your product used one app and your connector another, someone who signed up on the site and later chose **Continue with Claude** while adding the connector would arrive with two identifiers, which can lead to two accounts. One shared app for product and connector avoids that. Signing in with Claude is a Beta Service, so behavior can change.